**Inherited a Claude Managed Agents config and there's a key in it I've never seen: `inference_geo`. What is it for, and can I copy it onto our other agents?**

It pins the geography that serves the agent's model requests. The key sits in the `model` object and accepts `"us"` or `"global"`:

```json
{"id": "claude-opus-5-6", "inference_geo": "us"}
```

Before copying it, look at which model each agent runs. Setting `inference_geo` on a model that doesn't support geographic inference pinning returns a 400. The value also has to be permitted by the workspace's `allowed_inference_geos` list, which is checked when you save the agent. An agent without the key follows the workspace's default inference geo at the time each model request is served.